# Decision guide: throughput and backlog signals for Claude Code self-hosted environments

Claude Code self-hosted environments are in public beta on Team and Enterprise plans. Runners execute cloud sessions on your hosts, and an optional on-demand orchestrator starts runners as sessions queue. The right signal for throughput and backlog depends on how your fleet is built.

**Do you run the on-demand orchestrator?** Then use its series, which exist only on environments that run it.

- Throughput comes from `claude_code_self_hosted_orchestrator_spawn_hooks_total{result="ok"}`. The orchestrator is long-lived, so `rate()` over this counter stays meaningful. It rises once for each successful `spawn-runner` hook, which means it counts hook invocations. Pre-warming and repeated spawns for one session pull it away from the true session count.
- Queue depth comes from `claude_code_self_hosted_orchestrator_pool_pending_sessions`, where `pool` means the environment. Also alert whenever `claude_code_self_hosted_orchestrator_queue_circuit_broken_sessions` is above zero.

**Do you run a fixed fleet whose runners outlive their sessions?** That is the case when `--drain-grace-sec` is above `0`. Measure throughput from the runners:

```text
sum(rate(claude_code_self_hosted_runner_sessions_started_total[5m]))
```

**Do you run a fixed one-shot fleet?** With `--capacity 1` and the default `--drain-grace-sec 0`, each runner exits moments after its single session ends. The query above then has the same scrape-window problem as the end-of-session counters, whose increments a scrape rarely catches before the runner's series disappears. Rely on the queued-sessions count instead.

**Where does a fixed fleet show its backlog?** Not in Prometheus, because runners export no queue-depth series. Open the **Cloud environments** admin page at claude.ai/admin-settings/cloud-environments and check the environment's **Activity** tab.